"No email address means a bot," reads a comment in a moving company's usage tracker. After several dispatchers leave the firm, their old cloud conversations with Claude are suddenly counted as automated.

The email address is the wrong test. In the Compliance API remote session list (`GET /v1/compliance/apps/sessions/remote`, for Claude Enterprise organizations, scope `read:compliance_user_data`), a session is owned by either a user or an agent, never both, and two fields show which:

- On a user-owned session, `user` is an object with `id` and `email_address`, and `agent_id` is `null`.
- On an agent-owned session, `user` is `null` and `agent_id` holds an ID with the prefix `cagt_`.

`email_address` turns `null` when the owner is no longer a member of an organization that the Compliance Access Key can read. The former dispatchers' sessions still have a `user` object, so the tracker should check for that object and store `user.id`.